With `check_jti` enabled, which is its default state, a federation issuer in Claude Platform's Workload Identity Federation enforces single use of assertions. An assertion is the identity provider's JWT presented for exchange. If it carries a `jti` claim, it can be exchanged only once for that issuer, and Anthropic rejects a second exchange with the same `jti` as a replay. The check has one exception: an assertion without a `jti` claim is not subject to it.